**We launch Claude Managed Agents sessions from a scheduled job, fully hands-off. A colleague says the approval handler should just return `true` so nothing gets blocked. Reasonable?**

No, the safe answer runs the other way. Under the `auto` permission policy, a tool call in Managed Agents (a beta feature) can pause until your code allows or denies it. When no person is watching the run, your approval logic should deny those paused calls. A handler that always says yes is never the right implementation, whether the run is watched or not.

In the Anthropic Rust SDK's event-streaming pattern, the handler is a function that you write, named `approve`. For the scheduled job it can be this short:

```rust
fn approve(_name: &str, _input: &serde_json::Value) -> bool {
    false // unattended run: deny
}
```